**Q: Where do I pick which model my Claude project's threads run on?**

Open **Project settings > General** and look at the **Threads** setting. It holds both the model and the effort for new threads, a thread being what Claude starts for each task you send in the project conversation.

Check this setting before you send a new project its first batch of work, so the first threads start with the model and effort you intend. It's also possible to use a different model for a single task or thread. Claude Projects are in public beta on Pro, Max, Ultra, Team, and Enterprise plans.